A general counsel is laying out the calendar for a first overseas hire and wants to know which team has to finish its work by which moment. Can tax wait until payroll starts? Can HR join after the offer goes out?

Step 3 of the international-expansion skill, part of Anthropic's employment-legal plugin in the claude-for-legal repository, gives four functions their own triggers:

- **Tax counsel** is always required before the first hire.
- **Finance / Payroll** is required before the first paycheck.
- **HR / Total Rewards** is required before an offer is made.
- **Outside counsel** is marked "required — do not skip."

The answer to both of her questions is therefore no. For each of the four functions, the skill has Claude write out what the function must do and the questions legal should put to it.